The director of a three-person literacy nonprofit has a spreadsheet with thousands of possible funders and one afternoon a week to read it. She needs to know which handful deserve an application.

Kindora was built for this problem. Co-founded by Justin Steele, it uses Claude for AI-powered grant prospecting, the work of finding funders to approach. It evaluates funder fit the way a program officer would, a program officer being someone on the funder's side who has specific priorities. Thousands of matches are filtered down to the few worth pursuing.

Anthropic's case study explains the need: existing tools are often expensive and blunt, returning more matches than a small team can evaluate. Kindora is aimed at small and mid-sized nonprofits that can't afford enterprise prospecting tools or the staff to run them.